**When code still names a deprecated Opus model**

Suppose a project on Claude Models on Google Cloud (Google managed) still passes `claude-opus-4-1@20250805`, the ID of the deprecated Claude Opus 4.1. The developer can let Claude Code perform the migration to a newer model. The request to type in Claude Code starts with `/claude-api` and states the goal:

```text
/claude-api migrate this project to the latest Claude Opus model
```